**Structured outputs (`output_config.format`)**

Structured outputs is a feature of current Claude models (Claude Opus 5.5, Claude Sonnet 5.5, Claude Fable 5.1, and Claude Haiku 5.5) that guarantees the JSON in a response matches a schema. To use it, set `output_config.format` with a JSON schema in the request. It is the option to choose in place of assistant-message prefill, the technique of ending a request with a partial assistant message, which those models answer with a 400 and only the legacy Claude Haiku 4.5 accepts.